**Q: Weird one: I put `anthropic.claude-haiku-4-5` into `availableModels` next to `haiku`, and now plain `haiku` has vanished from Claude Code's `/model` picker. Bug?**

That's expected. `anthropic.claude-haiku-4-5` is an ID for Mantle, the Amazon Bedrock endpoint using the native Anthropic API shape. It resolves to the same model family as the `haiku` alias, and when Claude Code merges the list it retains only the more specific of the two, so the bare alias drops out.

To keep other versions selectable, name them by version prefix or full ID:

```json
{
  "availableModels": ["opus", "sonnet", "claude-haiku-4-5", "anthropic.claude-haiku-4-5"]
}
```

Replace the Mantle ID with one your account has been granted. Remember that `availableModels` limits the picker to the listed entries.